# Worked example: reading usage for a cached 200k-token document

A developer using prompt caching on the Claude Messages API has already cached a 200k-token document and now sends a 50-token question about it. The response reports this usage:

| Field | Tokens | What it counts |
|---|---|---|
| `cache_read_input_tokens` | 200,000 | Tokens retrieved from the cache |
| `cache_creation_input_tokens` | 0 | New tokens written to the cache |
| `input_tokens` | 50 | Uncached tokens after the last cache breakpoint |

A breakpoint is the `cache_control` marker that ends a cached prefix. Only the question comes after it here, which explains the small `input_tokens` value. The full input is the sum of the three fields:

```text
total_input_tokens = cache_read_input_tokens + cache_creation_input_tokens + input_tokens
```

That gives 200,000 + 0 + 50 = 200,050 tokens. Someone who treated `input_tokens` as the whole input would misjudge both the cost and the rate limit usage of this request.

Each field is billed at its own rate. The 50 uncached tokens are regular input tokens. The 200,000 cached tokens are charged as cache reads, at a fraction of the base input price, and the multiplier depends on the model. No write charge appears on this request. The earlier request that stored the document paid 25 percent more than base input if it used the 5-minute lifetime, or 2x base input if it used the 1-hour lifetime. The breakpoint itself added nothing, and using several would not have changed the pricing.

The two cache fields also show whether a caching strategy works. In this request, a large read count beside zero writes shows that the stored document was reused.